How does an organization start protecting stored Claude data with a key from its own cloud? Eligibility is the precondition, and an organization that meets it asks its Anthropic account team to turn the capability on. Adoption is a choice, since Claude products treat the capability as optional. It is called customer-managed encryption keys (CMEK), and under it Anthropic encrypts certain data at rest with a key that the customer holds.